**Handover note for the incoming Claude organization administrator**

Three changes from mid-November 2026 explain things you will notice in your first weeks.

**Account events for staff on our second email domain.** Since November 13, 2026, the Activity Feed of the Compliance API has recorded activities that belong to a member's account only for members whose email address is on a domain that the parent organization has verified. Sign-outs, account deletions, and sign-ins by email link or social login are among those activities. SSO sign-ins were not affected. Colleagues on the second domain, which we never verified, show these events up to the change and none after it, since older entries stayed in the feed. Verifying the domain would resume recording, but verification can affect SSO, so review that effect before you do it.

**Encryption key alerts.** On November 16, 2026, organization webhooks, a beta feature, gained two event types for customer-managed encryption keys. Our handler maps them to messages:

```python
KEY_EVENTS = {
    "external_key.failed": "Our key management service keeps refusing the key",
    "external_key.recovered": "The key works again",
}
```

The first event signals continued refusal by our key management service, and the second signals that the key works again.

**Text watermark.** As of November 16, 2026, text generated by Claude Opus 4.6, Claude Opus 4.5, Claude Sonnet 4.5, and Claude Haiku 4.5 carried Anthropic's text watermark on supported platforms. There was an exception: when a request to one of these models set `temperature`, `top_p`, or `top_k` to a non-default value, the text might not carry it. If a team asks whether its output from these models is marked, check those three parameters and the platform first.